**Q: I only catch 400s when registering an External Storage bucket, since all the endpoint's own errors are validation failures. That covers it, right?**

No, three of its codes come with other statuses. The Claude API's Create External Storage endpoint, currently in beta, can also return:

- `sandbox_egress_restricted` with HTTP 403
- `storage_already_registered` with HTTP 409, when the organization already has undeleted External Storage for the bucket
- `authorization_check_unavailable` with HTTP 503

A handler limited to status 400 misses all three. Read `error.details.error_code` from the response body for these statuses as well, and allow for the general HTTP errors that any Claude API method can return.